**Can we watch Claude activity from our existing security tools?**

*Question:* Our security team already lives in its own platforms. Do we have to build everything against the Claude Compliance API from scratch to see Claude activity there?

*Answer:* Not necessarily. Security and compliance platforms have built integrations on top of the Claude Compliance API, and these let your team monitor Claude activity inside tools it already uses. Check whether your platform is among the Compliance API integrations before writing your own. The underlying API, which pulls activity feed events, chat data, and file content, is available to Enterprise plan organizations and to Claude Platform customers in Claude chats. Dedicated government deployments such as Claude for Government use a separate Compliance API.